`segments.csv`, `valuation.csv` and `peer-comps.csv` are intermediate data files in the S&P Global tear-sheet skill from the anthropics/financial-services repository. The skill saves retrieved S&P Capital IQ data to such files in `/tmp/tear-sheet/` before building the Word document. Their columns are:

```
segments.csv:   period,segment_name,revenue,source
valuation.csv:  metric,trailing,forward,source
peer-comps.csv: ticker,metric,value,source
```

All three serve Equity Research, IB/M&A (investment banking) and Corp Dev (corporate development) tear sheets. Sales/BD tear sheets do not use them.